Sending thinking blocks back to the Claude API is mandatory in one situation and advised in the rest. A thinking block is the part of a response that holds a summary of Claude's thinking. During a tool loop, the application has to store these blocks and return them. On other turns it is recommended, since the models that keep earlier blocks make use of that reasoning.